**Right after swapping in a new Inference hooks signing secret, a handful of requests failed verification, then it cleared up. I thought rotation was instant?**

The cutover is immediate, but stragglers are expected. In Inference hooks, a feature for Claude Enterprise organizations only, requests signed with the previous secret can still arrive for about a minute after rotation, plus anything that was already in flight. A server that knows only the new secret rejects those.

For the next rotation, have your AI security server accept signatures from both secrets during the switchover. If your Python check is a function `verify(secret, headers, body)` that returns `True` for a valid signature, try each secret:

```python
valid = any(
    verify(secret, headers, body)
    for secret in (new_secret, previous_secret)
)
```